**Default startup behavior when the Claude Code remote settings fetch fails**

The remote settings fetch retrieves server-managed settings from Anthropic's servers when Claude Code starts. If it fails, the CLI by default continues on unexpired cached settings, with exceptions, and cached values that Claude Code withholds pending server confirmation stay withheld until a fetch succeeds. If the cache is expired or absent, a developer on a saved Team or Enterprise claude.ai login usually can't start a session. A session that does start can run without server-managed settings but still applies the device's endpoint-managed settings.